**Q: Does Claude Cowork have its own browser?**

It does. Claude Cowork includes a built-in browser, meaning the browser is part of Cowork itself. Cowork is the Claude product for collaborating with Claude on shared workspaces and long-running tasks, and the built-in browser is one of the features you can use there, along with live artifacts, projects, recurring task schedules, and letting Claude use your computer. If you are on a Team or Enterprise plan, browser use in Cowork is something that can be set up for those plans.